**Q: My MCP client's pagination loop stops when the cursor is falsy, so an empty string ends it. That's the normal end-of-list signal, right?**

That's a bug under the 2026-07-28 revision of the Model Context Protocol (MCP) specification. The revision clarified that an empty string is a valid pagination cursor, the value a client passes back to fetch the next page of results. Clients MUST NOT treat an empty-string cursor as the end of results. A truthiness test that lumps `""` in with a missing value breaks this rule and can stop paging too early. Rewrite the check so that an empty string is handled as a real cursor and the client requests the next page with it.